**Questions and answers: what reaches the platform and what reaches the customer under EFS**

When a company gets Enterprise Frontier Safeguards (EFS) through a platform, several kinds of information go to the platform first.

**Who hears about a revoked key or a failed bucket?**
Usually the platform's organization, by email from Anthropic. That covers a key that is revoked or disabled and a bucket that fails its daily check. The platform then tells the customer who holds the key or bucket, who fixes it in their own cloud account.

**Is the email enough?**
No. Customers with their own bucket should be asked to watch that new objects continue to arrive. On Claude Platform, subscriptions to encryption key events and customer-owned storage events add further notice. Recovery is the same as for any failed key or bucket.

**Where do Access Transparency records go?**
They go to the platform's Compliance API Activity Feed. The platform finds the customer from `user_profile_id`, or failing that by matching the message ID in `resource_details.id` against its log. A record lacking both fields names no customer.

**Will Sealed Safety Data appear there?**
Not on Claude Platform at present, because safety data in a bucket has no Access Transparency record.

**How is the platform told of a status change?**
On Claude Platform only, an organization webhook endpoint can subscribe to **Program status updated** in the Claude Console, or list `user_profile.program_status_updated` in `enabled_events` through the API.

**Who follows the eligibility list?**
The platform checks for new versions and applies the newest to unmarked customers. Customers who were eligible when first served with EFS keep their eligibility after leaving the list, unless Anthropic says otherwise.